`CLAUDE_CODE_DISABLE_LEGACY_MODEL_REMAP` is a Claude Code environment variable that switches off an automatic model substitution. On the Anthropic API, Claude Code remaps Opus 4 and Opus 4.1 to the current Opus version, and setting this variable to `1` prevents that remap.

```bash
export CLAUDE_CODE_DISABLE_LEGACY_MODEL_REMAP=1
claude
```

The remap doesn't run at all on Amazon Bedrock, Google Cloud's Agent Platform, or Microsoft Foundry, so those providers have no remap for the variable to prevent.